Changing Greenhouse user accounts in bulk is covered by four tools that Claude can call: `bulk_activate_users`, `bulk_deactivate_users`, `bulk_revoke_permissions_users` and `bulk_update_users`. Other records have bulk update tools as well, namely `bulk_update_departments`, `bulk_update_offices`, `bulk_update_openings`, `bulk_update_custom_field_options` and `bulk_update_blocked_spam_sources`. According to the Claude marketplace, these tools belong to the official Greenhouse MCP server, which connects Claude to a Greenhouse recruiting workspace.